**Q: I closed VS Code yesterday in the middle of a task with Claude. Is that chat lost?**

It's saved. The Claude Code VS Code extension stores each conversation as a session, so you can come back to a task later or work on several side by side.

To resume, click the **Session history** button at the top of the chat panel, then click the conversation you want. If you don't see that button, click the Claude icon in the VS Code Activity Bar, which opens the sessions list. Both lists show sessions for the folder you have open, so open the folder where you started the conversation.